**Q: After a Claude Code upgrade I see a field named `prompt_text` in our telemetry. What is it, and do I need to do anything?**

Claude Code 2.1.287 added `prompt_text` to the OpenTelemetry `user_prompt` event. It is a copy of the existing `prompt` field, provided for backends that nest dotted keys.

You need to act if you filter `prompt` anywhere. Since `prompt_text` holds the same content, Anthropic's instruction is to drop or mask it wherever you drop or mask `prompt`. A rule that matches only the name `prompt` would leave the copy in place. The changelog ties the addition to anthropics/claude-code#70763.